**Q: I keep two Claude Code Desktop sessions going on my iOS app and never say which simulator to use. Will they fight over one?**

A: When you run parallel sessions and a prompt doesn't name a simulator, Claude picks a running simulator that no other session is using. Skipping a simulator that another session is using requires Claude Desktop v18.35363.0 or later.

The simulator isn't reserved permanently. Once Claude finishes responding in one session, another session can install its build on that same simulator.

This applies to the iOS Simulator pane, which streams a simulated device beside your conversation. The pane is in public beta on macOS for Pro, Max, Ultra, Team, and Enterprise plans, but not for Enterprise organizations with a HIPAA configuration enabled or with a third-party provider.